A contractor adding company login to an internal Model Context Protocol (MCP) client has the sign-in page working, but her code discards everything once the user is logged in. Later steps then have nothing to show who the user is.

MCP's Enterprise-Managed Authorization extension lays out the login phase, and it ends with the client keeping a token. The MCP client redirects the browser to the enterprise identity provider (IdP), the company's login system. The user logs in there. The IdP returns an authorization code, which travels through the browser back to the client. The client sends a token request containing that code to the IdP and receives an ID Token.

At that point the user is logged in to the MCP client, which stores the ID Token. Her client later exchanges it at the IdP for an Identity Assertion JWT Authorization Grant (ID-JAG).